**Creation tools and editing tools in the mabl MCP server: a comparison**

The mabl plugin, found in the Claude marketplace on claude.com, is the MCP server for mabl and serves to author, run, edit, and analyze end-to-end tests. Its listing says that users and their coding agents can author, coordinate, execute, and maintain automated end-to-end test suites with it, as well as analyze failures and generate custom reporting, with all evidence retained for auditability. Two families of tool names line up with authoring and editing: those that begin with `create_` and those that begin with `edit_`.

| Object in the tool name | Creation tool | Editing tool |
|---|---|---|
| Application | `create_mabl_application` | |
| Branch | `create_mabl_branch` | |
| Credentials | `create_mabl_credentials` | |
| Data table | `create_mabl_data_table` | `edit_mabl_data_table` |
| Environment | `create_mabl_environment` | `edit_mabl_environment` |
| Flow | `create_mabl_flow` | `edit_mabl_flow_steps` |
| Plan | `create_mabl_plan` | `edit_mabl_plan` |
| Test | `create_mabl_test` | `edit_mabl_test_metadata`, `edit_mabl_test_steps` |

Data tables, environments, and plans pair up directly, since each has a creation tool and an editing tool with matching names. Flows differ slightly: the creation tool is `create_mabl_flow`, while the editing tool's name points to steps, `edit_mabl_flow_steps`. Tests have one creation tool, `create_mabl_test`, and two editing tools, one named for metadata and one named for steps. Applications, branches, and credentials appear among the eight creation tools above but have no counterpart among the six editing tools above.